**Q: I keep seeing `MuteAudio(0, true)` in Zoom Windows Meeting SDK sample code. My guess is that the zero stands for my own client. Have I read it correctly?**

Yes. According to the Windows Meeting SDK guide in the partner-built Zoom plugin, part of Anthropic's knowledge-work-plugins repository, a user ID of 0 often means "self". With `audioCtrl` as the `IMeetingAudioController`, passing 0 mutes yourself and passing a participant's ID mutes that specific user:

```cpp
audioCtrl->MuteAudio(0, true);      // Mute self
audioCtrl->MuteAudio(userId, true); // Mute specific user
```

Note the guide's wording: it says "often", not always. `MuteAudio` is the example it gives, and its bot samples use that same call to mute the bot right after `JoinVoip()`.